On her ultrawide monitor, Lena finds Claude's explanations hard to read because each line runs across the whole terminal. She has been shrinking the window by hand, which then squeezes the tables and code she actually wants to see wide.

Claude Code has a setting for this, `maxProseWidth`, which requires v2.1.282 or later and works in any settings file. It caps the width of the prose in Claude's responses so lines stay readable in a wide terminal. Paragraphs, headings, lists, and blockquotes wrap within the number of columns she picks, while tables and code blocks keep the full terminal width.

```json
{
  "maxProseWidth": 80
}
```

With this in `~/.claude/settings.json`, Lena can leave the window maximized: text wraps within 80 columns, and wide tables still use all the available space.